Every week, a concert promoter's assistant posts the same show details to a dozen local event calendars, each with its own web form. A developer has been maintaining a separate scraper-style script per site, and they break whenever a layout changes. She would like Claude Opus 4.8 to handle the submissions.

All of this work happens inside webpages, which is what the browser use tool on Claude Platform is for. Claude Opus 4.8 supports it under this identifier:

```text
browser_toolset_20260801
```

The name resembles that of the computer use toolset, `computer_toolset_20260801`, since both end in the same digits. Claude Opus 4.8 supports that toolset too, along with the `computer_20251124` tool version, but those belong to computer use. For filling in event-calendar forms on websites, `browser_toolset_20260801` is the one aimed at tasks inside webpages.